Exit code 0 stands for nothing found, 1 for a finding, 2 for a stopped run and 3 for the cap on the command line of the pull request review crew in anthropics/claude-quickstarts. One mode ties the crew's check to that code, so a finding that meets or exceeds the score line makes the check fail. In the same mode fixes are offered by default, and `offer_fixes = false` turns them off. That mode is enforce mode.